**`count` mode of the `Grep` tool (TypeScript Agent SDK)**

`count` is one of three values of `mode` in `GrepOutput`, the result of the `Grep` tool in the TypeScript Agent SDK. The other two are `"content"` and `"files_with_matches"`. Ordinarily `count` mode reports the number of matching lines per file. It switches to counting matches when two conditions hold together: the tool's `multiline` input is `true`, and the pattern can match a line break.